`health.check_interval` sets how often a self-hosted Claude Managed Agents server checks its inference credential for the readiness probe. It defaults to `60s` and can't go below `5s`. The companion setting `health.upstream_affects_readiness`, `true` by default, makes the readiness probe answer `503` while the inference provider, which is where the server sends model calls, rejects the server's credential. The defaults in YAML form are:

```yaml
health:
  check_interval: 60s
  upstream_affects_readiness: true
```